The coverage probe is the first of three probes in the Outsider Test, an exercise from Claude Academy's AI Capabilities and Limitations course for mapping an AI model's knowledge of your field. You ask the model about one mainstream topic and one niche topic, then compare the depth and accuracy of the two answers. You also watch the tone: the model may signal uncertainty differently for each, or deliver both with the same confidence.